A film festival's program builder knows the IDs of 80 posters it uploaded for Claude, and it checks them with 80 separate metadata calls. One request can do the job. The Claude Files API list endpoint accepts up to 100 file IDs as `ids[]` query parameters and looks up that known set without paging:

```
ids[]=file_011CPMxVD3fHLUhvTqtsQA5w&ids[]=file_011CNha8iCJcU1wXNR6q4V8w
```

Missing posters need deliberate attention. When an ID doesn't resolve to a file in the workspace, the API leaves it out of the response's `data` and returns no error. If three posters were deleted, `data` simply holds 77 entries. The builder finds the gaps by comparing the IDs that came back with the IDs it sent.

Such a request can't be combined with `page` or `limit`, and a set larger than 100 has to be split across several requests.